A news archive tags old articles in bulk through the Claude API. Its latest batch came back rejected with a 400 `invalid_request_error`, and the developer needs to find which request caused it and get the job moving.

```text
requests[{index}] (custom_id='{custom_id}'): The `fallbacks` parameter is not supported for batch requests.
```

The message points to the culprit in two ways: `{index}` is the request's index in the batch, and `{custom_id}` is its `custom_id`. That request sets `fallbacks`, the field for server-side fallback, the beta feature that retries a refused request on another model. Batches don't accept the field.

The fix is to remove `fallbacks` from the batch's requests, checking the others as well, since one is enough to reject the batch. For articles that get refused, the developer follows the separate procedure called "Retrying refused batch requests" in Anthropic's documentation.